`filesystem.denyRead` and `filesystem.denyWrite` in Anthropic Sandbox Runtime (srt) each produce two access control entries (ACEs) on Windows: an inheriting DENY ACE on the target and an inheriting `FILE_DELETE_CHILD` DENY on its parent.

```json
{
  "filesystem": {
    "allowWrite": ["."],
    "denyWrite": ["~/sensitive-folder"]
  }
}
```

The working-tree grant from `allowWrite` also withholds `FILE_DELETE_CHILD`. Together, these stop the sandboxed process from renaming or deleting a denied path via its parent directory.